**Do users lose their model preferences when sessions are forced to the default?**

An administrator of Claude Desktop on third-party (3P) can make all new chats, tasks, and Code sessions open on the default model without discarding what users picked before. The app retains their saved model and effort selections while the setting is on, and the selections take effect once more after it is switched off. The setting that can be reversed in this way is `alwaysStartWithDefaultModel`.